A graduate student spends the morning typing with Claude Opus about the structure of a thesis chapter, then leaves for a walk and wants to continue by speaking. He is unsure which model will answer when he starts talking. Voice mode, the spoken-conversation feature of the Claude apps, settles this with a default introduced in the July 23, 2026 update: it starts with the last model the user used in text chat. Because the student last typed with Claude Opus on his paid plan, voice mode defaults to Claude Opus, using its fastest version. Anthropic's stated reason is that people can then move between voice and text without starting over. If he prefers another model, he can change it mid-conversation from the model picker.